`dial tcp ...: connect: connection refused` for `host.docker.internal` is a failure covered by the `/create-docker-mcp-tunnel` command in Anthropic's mcp-tunnels plugin. It arises in a Docker MCP tunnel because rootless Docker can't reach the host's network namespace. The command's fix is to stop running the MCP server as a process on the host and to run it as a Docker Compose service instead.